**My script skips any Slack channel that has no `slch_` ID in the Claude Tag API, on the theory that there's nothing to learn. Reasonable?**

Skipping loses information, so add a fallback. An `slch_` ID is the Claude Tag API's ID for a channel, found through a lookup by Slack ID. If the lookup finds nothing and you're in a Slack Enterprise Grid, try again with the Grid's ID. If that also finds nothing, read the channel's workspace with inherited values (`include_inherited` set to `true`) and use those settings. A channel that isn't set up stores no settings of its own, so it follows its workspace. The Claude Tag API is in beta and available only to Claude Enterprise organizations.